The Skills Over MCP Working Group is a working group of the Model Context Protocol (MCP) project. Its mission is to define how agent skills are discovered, distributed, and consumed through MCP. In its charter, "agent skills" means rich, structured instructions for agent workflows. The charter points to native skills support in host applications as evidence of strong demand for this work.